**Who created a project, and how its activity is grouped**

A project's creator is identified in the Claude API's beta Analytics API by two things, a user ID and an email address, through the object `BetaAnalyticsProjectCreatorActor`. Chat project activity can be grouped by `"rbac_group_id"` or by `"user_id"`, the two options of `BetaAnalyticsProjectGroupBy`. For the daily activity data of each project, the object to look at is `BetaAnalyticsProjectActivity`.